**Q: Am I right that reading TRES organization settings over GraphQL doesn't need an org ID?**

You are. The organization is resolved from the auth token, so no org ID is needed. The tres-settings-management skill in the TRES Finance plugin for Claude Code gives this query structure for the TRES MCP GraphQL API:

```graphql
query {
  admin {
    orgName
    organizationSettings {
      # include only the fields relevant to the user's question
    }
  }
}
```

The skill also limits what goes inside `organizationSettings`. It tells Claude never to request all fields at once and to pick only the category relevant to the question. When field names are needed, `introspect("OrganizationSettingsObjectType")` discovers the available ones.